**Q: skill-creator viewer: where are the numbers comparing my skill against the baseline?**

They are on the "Benchmark" tab. The eval viewer used by the skill-creator skill in Anthropic's claude-plugins-official repository has two tabs, "Outputs" for clicking through test cases and leaving feedback, and "Benchmark" for the quantitative comparison. The "Benchmark" tab is a stats summary showing pass rates, timing and token usage for each configuration, such as the runs with the skill and the baseline runs. It also includes per-eval breakdowns and analyst observations. In the skill's workflow, Claude does an analyst pass before launching the viewer, reading the benchmark data for patterns that aggregate stats might hide.